An operations lead asks for a rule's impact, but her organization's connector may lack the usual preview query. She still needs a number.

The tres-rollup-review skill in the TRES Finance plugin for Claude Code normally counts a rollup rule's matches with `subTransactionRollupRulePreview`. If that query is not in the org's TRES Finance MCP schema, which is confirmed with `validate_query` or `introspect`, the skill falls back to one fully filtered count query. It is a single `subTransaction(... excludeRollups: true ...)` query that applies every one of the rule's filters and selects only `totalCount`. The fallback is slightly less precise than the engine preview, because it does not exclude the current incomplete period or the buffer tail. The skill therefore tells Claude to say so when reporting the number and to keep the `~` prefix on it.